**`mcpdo` refuses its daemon after an MCP Inspector upgrade**

Right after upgrading the MCP Inspector, `mcpdo` commands can be turned away because the background daemon that holds connections still belongs to the old release. Run `mcpdo daemon stop` to clear it. No manual start is needed, since the following command launches a new daemon. In normal use the daemon shuts itself down roughly a minute after its last connection closes. The error that identifies this leftover-daemon case is `daemon_version_mismatch`.